A corporate development analyst needs several years of reported numbers for a listed company and does not know which document to pull or where the statements sit inside it.

Step 1 of Task 2 (Financial Modeling) in the initiating-coverage skill, from Anthropic's anthropics/financial-services repository, gives Claude the route for public companies. Claude goes to SEC EDGAR at https://www.sec.gov/edgar/searchedgar/companysearch.html and searches by company name or ticker. It downloads the latest 10-K, which is the annual report, and navigates to Item 8: Financial Statements and Supplementary Data. The historical statements that the model rests on are extracted from there.

One condition changes this. If historical financials are already extracted, Step 1 is skipped and the work moves to Step 2, which models revenue. Had the analyst arrived with a finished file of past statements, the download would be unnecessary.